**Loading a month of costs into the warehouse**

Tomás, a data engineer at a media company, needs last month's Claude costs per cost code in the company's reporting database, day by day.

The Analytics API cost report on Claude Enterprise returns spend grouped by project tag, a category such as `cost_code` set on projects. The organization turns on the Analytics API, and the Primary Owner creates a key with the `read:analytics` scope. He then calls:

```
GET /v1/organizations/analytics/cost?starting_at=...&ending_at=...&time_bucket_width=1d&group_by[]=tags.claude_project[cost_code]&limit=1000
anthropic-version: 2026-10-21
anthropic-beta: analytics-usage-cost-2026-08-24
```

`time_bucket_width=1d` gives daily buckets, which cover up to 31 days per call, enough for a full month. If the response has `has_more` set to true, he keeps paging. The API is in beta, so paths and names may change.